# Choosing filters for List projects in the Compliance API

Every query parameter on `GET /v1/compliance/apps/projects`, the List projects endpoint of Claude's Compliance API, is optional. The question being asked determines which ones to send.

**Projects in particular organizations.** Use `organization_ids[]`, an array of strings. An entry can be an `org_...` ID or an organization UUID. When the IDs are not yet known, `GET /v1/compliance/organizations` enumerates them.

**Projects for particular users.** Use `user_ids[]`, also an array of strings. The IDs come from `GET /v1/compliance/organizations/{org_uuid}/users`, which takes an organization's UUID in its path.

**Projects from a time range.** Use `created_at` to bound creation time or `updated_at` to bound the last update. Each is an object whose members are RFC 3339 date-time strings:

| Bound | Matches |
|---|---|
| `gt` | After the time |
| `gte` | At or after the time |
| `lt` | Before the time |
| `lte` | At or before the time |

For projects created in June 2025, set `created_at.gte` to `2025-06-01T00:00:00Z` and `created_at.lt` to `2025-07-01T00:00:00Z`.

**Projects that arrived with old timestamps.** Send no time filters. A project can join the list with earlier timestamps, and leaving out `created_at` and `updated_at` is the way to list those as well.

**A different page size.** Set `limit`, the maximum number of results per response. The smallest allowed value is 1 and the largest is 100. A request that omits it gets the default of 20, so a long listing can raise it to 100.